**Any results from Adam Ward's Claude Code digest, or just time saved?**

Ward, a field marketer at Anthropic, cited a concrete result in his August 24, 2026 article: registrations for an executive dinner had recently doubled in a week. He offered this as evidence that the digest, a personalized Slack briefing sent weekly to account executives, was working. In his words, the doubling happened "purely because the right reps had the right event in front of them on Monday morning." Both the figure and the explanation for it are Ward's own.